**Q: I assumed Claude Code only rejects a worktree when it finds something wrong in the git setup. If it can't read the `.git` entry at all, won't it just carry on?**

No, it refuses in that case too. Before Claude Code adopts a directory as the isolated checkout for a session or subagent, it checks the directory's git identity. If the directory has a `.git` entry that Claude Code can't read, it doesn't assume the worktree is safe. You get an error starting `Refusing to use <path> as an isolation worktree`.

The directory stays on disk after the refusal. When the message says the git identity could not be verified, address the cause it names before you delete anything, because the directory may be healthy.